`WorktreeCreate` and `WorktreeRemove` are Claude Code hooks that supply custom logic for worktree isolation, the feature that gives each session its own working directory. Claude Code relies on git for this by default. In a project kept in SVN, Perforce, Mercurial or another version control system, `WorktreeCreate` holds your logic for creating the isolated directory, and `WorktreeRemove` holds the cleanup logic that runs when the session ends. Configure them as a pair.